**What happens after I submit a batch to Claude? How do I get the answers back?**

The Message Batches API, Claude Platform's feature for asynchronous bulk processing, follows three steps.

1. The system creates a new Message Batch containing the Messages requests you submitted.
2. That batch is processed asynchronously, and every request in it is handled independently of the others.
3. You poll for the batch's status, which means checking on it periodically, and retrieve the results once processing has ended for all of its requests.

Submitting therefore does not hand you Claude's responses. Your code needs a later stage that checks the status and collects the results.